**Troubleshooting: students only want better prompts**

*Context: teaching the Description-Discernment loop with the approach of Claude Academy's Teaching AI Fluency course.*

**Symptom.** Students ask for wordings that will get good answers out of an AI, and they treat each request as a finished transaction.

**Explanation.** The course expects this starting point. Students often arrive thinking about "prompt tricks". What they need to develop is a more sophisticated understanding of how to build a genuine collaborative relationship with AI. The instructor's task is to help them move beyond automation and toward genuine augmentation.

**What to check.** The course uses the term cognitive environment for the shared context in which humans and AI work together effectively. Look through a student's conversations for the three things that successful environments include:

- a vocabulary that the student and the AI share
- interaction patterns that have become established
- mechanisms for building on earlier exchanges

**Remedies.** Three teaching strategies from the course address cognitive environment building.

1. Change the assignment design so that the work requires multiple interactions with the AI over time.
2. Show students your own process for collaborating with AI.
3. Encourage students to document how their interactions evolve.

As an illustration, an assignment that can be completed with one request leaves a student nothing earlier to build on. Spreading the same task over several sessions gives terms and patterns room to form, and the student's documentation shows how they developed.